The old stack shouldn't go down until the new release's settings are in place, so a Docker Compose upgrade of self-hosted Claude Managed Agents checks for the new `.env` first. In the old Compose directory, and without `-v`, which would delete the database, run:

```bash
ls "<new-directory>/.env" && docker compose down
```

Next, build and launch the new stack with a command that waits for a healthy server:

```bash
cd "<new-directory>" && docker compose up --build -d
```

In both, `<new-directory>` means the full path to the `compose` directory of the new archive.